`metadata.user_id` on a Claude Messages API request adds detail that a company's user profile lacks. The profile stands for the company as a whole, so when a request comes from one person you can identify, you may put an identifier for them in this optional field as well. It lives in the request's own `metadata` object, which is distinct from the `metadata` field of the user profile.